A backend developer at a logistics company keeps shipping changes behind on/off switches, and she wants her coding assistant to help from the first decision to the final removal, not just with one step. Those switches are called feature flags, and her team manages them in Unleash.

The Claude marketplace lists a plugin for this, called Unleash Feature Flags. It provides Unleash feature management for Claude Code. Its skills span the full flag lifecycle: they evaluate risk, create flags and wrap code in them, plan rollouts, clean up stale flags, and migrate flags from GitLab. Because the coverage runs from risk evaluation through cleanup, she can use one plugin for each stage. She gets it from its marketplace page, which has an "Add to Claude" link.